Does Anthropic connect to a Kubernetes issuer's address during Claude API Workload Identity Federation (WIF) if the keys were pasted into the federation issuer? It does not. The registered `issuer_url` is checked against the token's `iss` claim and used for nothing more. That behavior belongs to the JWKS mode named `inline`. A cluster whose issuer can be reached publicly should be registered with `"jwks": {"type": "discovery"}` instead.